A test plan for a catering company's prompt filter includes a spoken scenario, since kitchen leads talk to Claude while prepping. The developer expects two results: every tool call logged, and her carefully worded refusal shown to the speaker. Neither expectation is safe.

The filter is an AI security server for Inference hooks, the Claude Enterprise feature that gets an allow or deny verdict on governed requests. In voice mode, prompts and tool calls are sent to the endpoint as well, but a small share of tool calls isn't. Inference hooks therefore shouldn't be the only control for voice.

Denials look different there too. When the endpoint denies a request in voice mode, the call usually ends with a general error message, and the text in `deny_reason` isn't shown. The plan should expect an ended call without her explanation.